**Code review: a script that reports RBAC Group settings for a Plugin**

The submitted script runs for a Claude Enterprise organization and should report which RBAC Groups hold their own installation setting for an organization-owned Plugin, and when each last changed. It makes one Plugins API call per Plugin:

```bash
curl https://api.anthropic.com/v1/organizations/plugins/$PLUGIN_ID/installation_settings \
    -H 'anthropic-version: 2026-10-21' \
    -H "Authorization: Bearer $ANTHROPIC_API_KEY"
```

The URL, version header and Bearer-token `Authorization` header are correct. Four changes are requested.

**Filter on the server.** The script discards the organization-wide record after downloading it. The optional `target_type` parameter does this job: `rbac_group` keeps only group settings, and `organization` keeps only the organization-wide one.

**Follow pagination.** Without `limit`, List Plugin Installation Settings returns 20 items, so a Plugin with more group settings than that is reported incompletely. Raise `limit` to its maximum of 100 and, whenever `next_page` is a string instead of null, repeat the call with that token as `page` (maximum length 2048).

```bash
curl "https://api.anthropic.com/v1/organizations/plugins/$PLUGIN_ID/installation_settings?target_type=rbac_group&limit=100" \
    -H 'anthropic-version: 2026-10-21' \
    -H "Authorization: Bearer $ANTHROPIC_API_KEY"
```

**Use the right timestamp.** The report prints `created_at` under "last changed". That field records when the target first received a setting for the Plugin; `updated_at` is the time of the last change. Each item also supplies `type`, `plugin_id`, `installation_preference` and `target`.

**Pace the loop.** The key's organization (the parent, for a key without an organization of its own) gets 300 requests per minute, shared with every other Plugins API `GET` and validation request. Larger pages spend fewer of them.